# Worked example: a cold outreach email in the Brand Voice plugin

The brand-voice-enforcement skill of Tribe AI's Brand Voice plugin for Claude Cowork has a reference file, before-after-examples.md, that rewrites a cold outreach email. The generic draft begins its body this way:

```
I wanted to reach out because I think our product could be a great fit
for your team. We offer an AI-powered platform that helps sales teams
be more productive.
```

The enforced version replaces it with this opening:

```
Your team closed $12M last quarter — impressive. But our data shows
mid-market SaaS teams like yours typically lose 23% of qualified pipeline
to slow follow-ups.
```

Three voice attributes (named qualities of the writing) account for the change. The rewrite is Confident because a bold claim and specific data lead where "I think our product could be" once stood. It is Data-driven because concrete numbers take the place of the vague phrase "more productive". It is Direct because it drops "I wanted to reach out" and gets to the point immediately.

Tone is described with three settings. Energy is high, meaning active language, short sentences and urgency. Formality is medium, which the file glosses as professional but conversational. Technical depth is low, so the email covers outcomes and impact and leaves out feature descriptions. The wording includes "buying signals" and "pipeline", terms that are industry-specific but accessible to a VP of Sales.

The $12M and 23% figures belong to a fictional B2B SaaS company. When enforcing a brand voice, Claude is told to swap such data points, along with product names and metrics, for data drawn from the user's actual brand guidelines and context.